**Q: My travel itinerary from Claude is all text. I'm a visual person and I'd love to see the places before I go. What should I type?**

Ask for the photos directly. This instruction to Claude adds them to a travel itinerary: "Include small thumbnail images at key locations with links to photo galleries." The sentence requests two things. The thumbnails are small images placed at the key locations in your itinerary, which lets you preview each place visually. The links lead to photo galleries, where you can browse fuller image sets for a spot that interests you.